# How to switch Kubernetes sandboxes to gateway mode in self-hosted Claude Managed Agents

The egress gateway, `cma-egress`, is a proxy between your sandboxes and the internet in self-hosted Claude Managed Agents, which is available by request through your Anthropic account team. On Kubernetes, you turn on the server's side first and the sandboxes' side last. These steps cover the sandboxes' side.

**1. Find the Service names.** Run `kubectl -n cma-server get svc`. A new install names the two Services `cma-server` and `cma-server-egress`.

**2. Find the cluster's API endpoint.** Run `kubectl get endpoints kubernetes -n default`, which prints the endpoint's addresses and its port.

**3. Edit `cma-values.yaml`.** Change the mode to `gateway`, add the `gateway` block, and leave the other `egress` values in place. `serviceIP` is the free IPv4 address in the cluster's Service range that you picked for the gateway.

```yaml
egress:
  mode: gateway
  gateway:
    serviceIP: 34.118.224.53   # the address that you chose
    serverService: cma-server
    serverEgressService: cma-server-egress
    apiServerCIDRs:
      - 203.0.113.10/32        # the cluster's API endpoint
```

**4. Handle the port.** When step 2 shows a port other than 443, set `egress.gateway.apiServerPort` as well. Clusters where Amazon VPC CNI enforces network policy are the exception. There, `apiServerPort` stays at `443`, and `apiServerCIDRs` gets one more entry: the `CLUSTER-IP` from `kubectl get service kubernetes -n default`, written as a `/32`.

**5. Upgrade the chart.**

```bash
helm upgrade cma kubernetes/chart --namespace cma -f cma-values.yaml --wait
```

A conflict over `.spec.replicas` can stop this upgrade. In that case, scale the dispatcher to one replica and run the same upgrade a second time:

```bash
kubectl -n cma scale deployment cma-dispatcher --replicas=1
```